**Code review flagged that I put test output in my reply to Claude's `wait` call. Claude was waiting for it, so why's that wrong?**

The output belongs to the slow call. In Anthropic's Python loop for async tools on the Messages API, the `wait` answer is only a short status: "A result arrived.", "No news. The wait ended after N seconds." or "No call is running." The output travels in a separate `tool_result` under the slow call's own `tool_use_id`, in the same `user` message, after the results for the current response's calls:

```python
{"role": "user", "content": [
    {"type": "tool_result", "tool_use_id": wait_id, "content": "A result arrived."},
    {"type": "tool_result", "tool_use_id": tests_id,
     "content": "Output of the tests of api:\n227 passed, 1 failed (test_login)"},
]}
```

Here `wait_id` and `tests_id` are the ids of the two `tool_use` blocks.